Players of a text adventure game complain that the narrator's scenes land on screen in one block after a pause. The designer wants the words to appear while the scene is still being written.

The narrator runs on Claude Managed Agents (beta), which offers live previews: partial pieces of a message, called deltas, delivered on the session's event stream. With the Anthropic Go SDK, the game requests them when it opens the stream, by setting `EventDeltas` to include `"agent.message"`:

```go
stream := client.Beta.Sessions.Events.StreamEvents(ctx, session.ID, anthropic.BetaSessionEventStreamParams{
    EventDeltas: []anthropic.BetaManagedAgentsDeltaType{"agent.message"},
})
defer stream.Close()
```

The game does not have to stitch the pieces together, because the SDK assembles the deltas. It declares an `anthropic.BetaManagedAgentsEventAccumulator`, calls its `Accumulate` method on every event, and on each `event_delta` reads the scene so far from `AgentMessageText(event.EventID)`.